A warehouse manager asks an inventory agent on Claude Opus 5.5 to audit stock, and the agent makes a dozen lookups in a row. Midway, the app tells Claude to ease off, yet the change does not apply during the remaining lookups. It begins only when the manager types another question.

That is how per-message effort works. This Claude API beta (header `mid-conversation-output-config-2026-07-01`) sets a level with an empty system message such as `{"role": "system", "content": [], "output_config": {"effort": "low"}}`. The level starts at a `user` turn with new input. Lookup results go back to Claude in `user` turns too, but a turn holding nothing except `tool_result` blocks is not new input, so it does not start the level. Once active, the level lasts until a later message changes it, so the app need not add a new message each turn.